**What a connector tool allow rule matches**

An exemption from Auto mode review in Claude Desktop on 3P applies to one named tool and leaves the rest of that server's tools out. Because names alone decide the match, a user's own MCP server with an identical server name gets the exemption for its tool of that name too. The two names come from the `managedMcpServers` entry's `name` and from the tool. Only ASCII letters, digits, `_`, and `-` stay as written; anything else turns into `_`, which makes a `Ticket Tracker` server `Ticket_Tracker`. The resulting `permissions.allow` rule is written `mcp__<server>__<tool>`.